**Q: I've used pip for years. Am I forced to switch to UV for the Claude Academy MCP chatbot project?**

No, pip works too. The dependencies of `cli_project.zip`, the Python MCP (Model Context Protocol) chatbot starter from the Claude Academy course "Claude with Google Cloud's Vertex AI", can be installed with either UV or pip. UV is the recommended option. Installing dependencies is the second setup step, after you add your Anthropic API key to the `.env` file, and the project's `README.md` has the detailed setup instructions. The launch command differs as well: the chatbot starts with `uv run main.py` if you use UV, or with `python main.py` if you use standard Python.